**Thirty seconds, two minutes, fifteen minutes**

Three timings shape a wait for a plugin content scan. Thirty seconds is the interval between reads. Roughly 1–2 minutes is how long most scans take. Fifteen minutes is one reasonable point to give up, and the client must enforce it because the Claude Enterprise Plugins API has no time limit of its own. The loop ends when `content_scan.status` moves off `processing`, and it is unnecessary when `content_scan` is `null`. Each read goes to `GET /v1/organizations/plugins/{plugin_id}/versions/{version}`.